The synchronous `anthropic.Anthropic` client drives Anthropic's Python loop for async tools on the Claude Messages API. Requests go through `client.messages.create` with the model `claude-opus-5-6`, and slow tool work runs on a `concurrent.futures.ThreadPoolExecutor`. The client is created with 10 retries in place of the SDK's default of 2, because a short API overload could otherwise end the loop while a call is running.

```python
from concurrent import futures

import anthropic

client = anthropic.Anthropic(max_retries=10)
executor = futures.ThreadPoolExecutor()
response = client.messages.create(model="claude-opus-5-6", max_tokens=16000, tools=tools, messages=messages)
```